Tomorrow morning, Theo's contracts professor may pick his name from the roster without warning and question him in front of the class. He has finished the reading and has one evening left, and he does not know which parts he would stumble on aloud.

Being questioned this way is a cold-call, and the Law Student plugin in the Claude marketplace includes a skill for it named cold-call-prep. According to the listing, the skill predicts the professor's likely questions and drills them Socratically, so Theo practices by answering questions himself. It also flags where the student is shaky, so that the student knows what to re-read before class. For Theo, those flags show which passages deserve the rest of his evening. The questions are predictions of what is likely, and the professor's actual questions may differ.